**Making project standards carry over between conversations**

A team's coding standards, its architectural decisions and its notes about a particular project should apply every time Claude Code works on the code. Writing them down in the right place achieves that, because Claude Code automatically reads one kind of file in future conversations and lets its contents shape every interaction. The tool grows more useful over time as it learns more about the project this way. That file is `CLAUDE.md`.